# Questions and answers: logging threads and tools in Managed Agents

These answers cover an event logger for Claude Managed Agents that reads `GET /v1/sessions/{session_id}/events/stream`.

**Which headers does the endpoint accept?**
Stream Events belongs to the beta API reference and lists three headers, each optional. `anthropic-version` and `anthropic-workspace-id` are strings, and `anthropic-beta` is an array of AnthropicBeta values.

**How does the logger learn that a child thread exists?**
Creation of a child thread produces `BetaManagedAgentsSessionThreadCreatedEvent`. It is written to the output stream of the parent thread, which lets clients watching the session notice the new child.

**Why are there two event types for agent-to-agent messages?**
Each describes one side of the exchange. The sender's output stream gets `BetaManagedAgentsAgentThreadMessageSentEvent`, an observability event emitted at sending. The target thread's input stream gets `BetaManagedAgentsAgentThreadMessageReceivedEvent`, a delivery event written on arrival.

**Can one handler cover every tool call?**
Only if it matches several types, because the stream separates tools by origin. Invocations of built-in agent tools arrive as `BetaManagedAgentsAgentToolUseEvent`, and their results as `BetaManagedAgentsAgentToolResultEvent`. Tools supplied by an MCP server use `BetaManagedAgentsAgentMCPToolUseEvent` and `BetaManagedAgentsAgentMCPToolResultEvent`.

**Where do custom tools fit?**
The agent's call appears as `BetaManagedAgentsAgentCustomToolUseEvent`. A logger that subscribes only to the built-in and MCP types will omit these calls from its record.